Devin's data team serves a reporting playbook from a Model Context Protocol (MCP) server. It has folders of reference notes and sample scripts, and Devin maintains a hand-written index of file names so that agents can see what each folder holds. The index keeps going stale.

The MCP Skills Extension proposal (SEP-2640, created 2026-04-23) offers a method for this. When the playbook is served as a skill, meaning a directory of agent instructions whose files are MCP resources, `resources/directory/read` returns the direct children of a directory resource. An agent gets scoped navigation of the skill's supporting files, one directory level at a time. The method is optional, unlike `skills/list` and `skills/get`, so Devin has to choose to implement it, and a host cannot count on every server with the extension supporting it.